**`claude plugin uninstall`**

`claude plugin uninstall <plugin>` removes a Claude Code plugin, such as one you no longer trust. Run it in your shell and pass the `--scope` the plugin was installed at. Adding `--prune` also removes auto-installed dependencies that no remaining plugin needs.

```bash
claude plugin uninstall <plugin> --scope <scope> --prune
```

Sessions that were already open keep running the plugin after the uninstall, so restart them.